Filenames in a Claude Managed Agents session (beta) are picked by the agent or by whoever uploaded the file, not by the program that downloads them. For that reason, Go code using the Anthropic SDK does not build local paths from `f.Filename`, though it can still print the name next to the ID. The path on disk combines a directory named after the session with the file ID, `f.ID`:

```go
outDir := filepath.Join("session_files", session.ID) // create with os.MkdirAll(outDir, 0o755)
if err := os.WriteFile(filepath.Join(outDir, f.ID), data, 0o644); err != nil {
    panic(err)
}
fmt.Printf("%s %q\n", f.ID, f.Filename)
```